**Q: I thought broker sign-in meant you log in once and never again, but Claude Desktop on 3P just asked one of my users to sign in a second time. Why?**

Silent renewal lasts only as long as the broker is able to renew. The OS identity broker, the Microsoft sign-in component on Windows and macOS, holds the credential and refreshes it from the device's primary refresh token without involving the user. When it can no longer do that, Claude Desktop prompts for a new sign-in. Two examples of what causes this are the device falling out of compliance and the user's sessions being revoked in Microsoft Entra, so check both for that user.